Entra allows an `https://` identifier URI only when the domain is one of the tenant's own verified domains. That rule matters when you register the app that stands for the Claude API audience in Workload Identity Federation, because most Microsoft Entra tenants cannot register a URI like `https://api.anthropic.com`. A format built from the registration's own client ID avoids the restriction and is accepted everywhere, so the audience should be identified as `api://<APP_ID>`.